After successfully asking one family for a raise, a nanny wonders what she would gain by joining with other domestic workers, since she managed this on her own. Ai-jen Poo, Co-founder and President of the National Domestic Workers Alliance (NDWA), addressed this when Anthropic asked about goals beyond negotiating for Ask Aya, NDWA's AI support tool built on Claude. Poo said there is a different level of impact that can be achieved in community. In her words: "Being connected to a collective voice for your workforce leads to a different outcome for you individually and for the whole workforce than what you can negotiate on your own." Her claim covers two levels at once: the result changes for the nanny herself, and it changes for nannies, cleaners, and home care workers as a group.